Hannah writes onboarding notes for her agency's developers. In a Claude Code cloud session she looks for a skill her team keeps on claude.ai, `brand-voice`, and finds it listed with a prefix she never typed. She wonders whether her notes, which use the short name, are now wrong.

The prefix comes from Claude Code 2.1.269 (September 11, 2026). That release changed skills synced from claude.ai in cloud sessions to be named `anthropic-skills:<name>`, matching the naming in Claude Desktop. Her skill therefore appears as:

```
anthropic-skills:brand-voice
```

The bare name, `brand-voice` without the prefix, still works when nothing else uses it. Hannah's notes remain valid under that condition. If something else in the session has the same bare name, she should write the full `anthropic-skills:` form to refer to the synced skill.